**Q: Which parts of the privacy-legal practice profile do teams end up revising most?**

According to the cold-start-interview skill in Anthropic's claude-for-legal privacy-legal plugin, people adjust three parts of the practice profile most. The profile is the CLAUDE.md file that describes how the privacy team works. The data processing agreement (DPA) playbook changes as the team negotiates more and hardens its positions. The regulatory footprint, the list of regulations that apply to the company, changes as the company enters new markets. The response timing and systems list for data subject access requests (DSARs) changes as the data landscape changes. Claude is told to mention these three in its closing note that anything can be changed later.